The cold-start-interview skill of the ai-governance-legal plugin (anthropics/claude-for-legal) includes a warning for teams that have no vendor AI terms. It has Claude say that their vendor agreements may have no AI-specific provisions, and it names three consequences: vendors can train on the customer's data, change their models without notice, and disclaim all liability for AI errors. The suggested follow-up is to review the next renewal.